**Pinned region or Google-chosen region for Agent Platform requests**

A Claude apps gateway that sends inference to Google Cloud's Agent Platform can either hold all requests in one region or let Google pick an available region per request. The second option removes the work of following per-region model availability, and it uses the platform's global endpoint. The choice is made with the `region` field of the `vertex` upstream in `gateway.yaml`:

```yaml
    region: us-east5   # every request goes to this region
    # OR
    # region: global   # Google routes to an available region
```